Two engineers on the same mobile team compare setups and find that Aisha's copy of Claude Code is current while Ben's is months behind. Neither has ever touched it since the first day. Aisha used the native installer, and Ben used Homebrew.

The install method explains the gap. Native installs of Claude Code, Anthropic's coding agent, auto-update in the background. If Aisha wants an update immediately, she can force one:

```bash
claude update
```

Homebrew and WinGet installs do not auto-update, so they have to be upgraded by hand periodically. Ben needs to run:

```bash
brew upgrade claude-code
```

A teammate on Windows who installed through WinGet has the same chore with a different command:

```powershell
winget upgrade Anthropic.ClaudeCode
```